**Q: I want users to review the agent's edits after the run ends and then optionally undo them. I've saved the checkpoint UUID from the Claude Agent SDK stream. Is that all I need to keep?**

A: Keep the session ID as well. File checkpoints (restore points identified by a user message's UUID) are tied to the session that created them, so rewinding after the run has finished means resuming that session. Capture the ID while you read the response stream.

In Python, read `session_id` from a `ResultMessage`:

```python
async for message in client.receive_response():
    if isinstance(message, ResultMessage):
        session_id = message.session_id
```

In TypeScript, read it from a message that has the field:

```typescript
for await (const message of response) {
  if ("session_id" in message) {
    sessionId = message.session_id;
  }
}
```

Later, pass the value as the `resume` option with checkpointing still enabled, then call `rewind_files()` (Python) or `rewindFiles()` (TypeScript) with the checkpoint UUID.